**Q: No Learning Commons connector here. Does that mean `k12-lesson-differentiation` won't tier my math lesson?**

It doesn't mean that. When the Learning Commons Knowledge Graph (KG) is not connected for a math lesson, Anthropic's `k12-lesson-differentiation` skill tells Claude to proceed from best knowledge and to disclose this in a footer on the teacher plan. The footer reads:

"Generated without the Learning Commons KG. Prerequisite grounding and misconceptions reflect general best practice."

With the connector available, the skill would look up the prerequisite standard and the misconceptions in the Knowledge Graph, and those calls would be mandatory before drafting. The footer tells the teacher that these parts came from general best practice this time.